`incident-investigate`, a skill in Anthropic's claude-tag-oncall plugin, starts from a one-line ask or an alert thread. It restates the symptom and then checks three things in parallel: what changed, where errors concentrate, and the paging history. It proposes a fix, carries the fix out on a person's confirmation, and verifies the before/after result. By default the skill also makes the first pass on alert posts that nobody asked about, once it has judged that the post is an alert and not ordinary chat.